Caption cleanup on a video-hosting site already reads well: Claude fixes punctuation and line breaks, and reviewers are satisfied. What the developer wants is the same quality for less money, or perhaps delivered sooner.

An eval hill-climb, the change-and-rescore loop run by `/claude-api hillclimb`, can aim at efficiency. One goal cuts cost per request and another cuts latency. Each holds the headline metric, the eval's main quality score, within noise of the baseline.

Choosing either goal requires a matching entry in the `perf_fields` list of `_state.json`, the climb's state file. A cost goal needs `cost_usd` there, and a latency goal needs `latency_s`. This applies even if the developer never picked that field as a display column while building the eval, because the goal forces the column. If caption spend was left out originally, `cost_usd` gets added before the rounds begin.